Marcus, a release engineer, sets phone reminders to look at Slack threads: one to see whether a long job has finished, another to nudge a discussion that tends to go quiet. He would rather be told than keep checking.

Claude Tag can do that checking in. It is the Slack experience in which people tag @Claude to hand over tasks, offered in beta on the Team and Enterprise plans. Claude does more than reply when spoken to: it can reach out on its own initiative. Two examples match Marcus's reminders exactly. Claude can post once a job finishes, and it can tag him when a thread stalls. He hands the task to @Claude in a channel that a Primary Owner or Owner has set up, and the exchange stays visible to everyone in that channel.